**`sample document` fields in ASM**

`sample document` must wrap sample fields in Allotrope Simple Model (ASM) output, according to the field classification guide of the instrument-data-to-allotrope skill (Bio-Research plugin). Seven fields belong inside it: `sample identifier`, `written name`, `batch identifier`, `sample role type` (standard, blank, control, unknown), `location identifier` (well position such as A1), `well plate identifier` (plate barcode) and `description`. In the guide's correct example, `measurement identifier` and the measured `absorbance` stay directly on the measurement:

```json
{
  "measurement identifier": "TEST_001",
  "sample document": {
    "sample identifier": "Sample_A",
    "location identifier": "A1",
    "well plate identifier": "96WP001"
  },
  "absorbance": {"value": 0.5, "unit": "(unitless)"}
}
```